Under the heading "Document Types", the `documentation` skill in Anthropic's Engineering plugin covers five kinds of technical document. They are the README, API documentation, the runbook, the architecture doc and the onboarding guide. For each of the five, the skill gives a short list of the contents that the document should include.